**Worked example: placing allopurinol with the asset-comps skill**

The asset-comps skill in Anthropic's anthropics/life-sciences repository lists the competitors of a subject drug asset, giving each a category and a threat level. Suppose the subject asset is a new xanthine oxidase inhibitor for gout.

**Finding candidates.** Licensed data comes first if the user has it. The trial registry, the primary source, supplies the indication-wide pipeline, and ChEMBL handles target and mechanism enumeration. Web searches fill gaps through the templates "[indication] treatment guidelines", "[target] inhibitor pipeline" and "[indication] phase 3 pipeline [current year]", with gout and xanthine oxidase filled in.

**Choosing a category.** The six options are `same_target`, `target_specific_soc`, `baseline_soc`, `adjacent_mechanism`, `other_pipeline` and `withdrawn_failed`, with SOC short for standard of care. Target-specific SOC means a marketed competitor with the same mechanism. Baseline SOC means treatments the subject asset would be added to or used after, plus approved drugs now little used.

**Setting the level.** Level 1 (direct threats, exhaustive research) normally includes any drug approved in the indication and in current use that a patient could get instead, whatever its mechanism. Older generics that patients usually try first are an exception and stay at Level 2 (important context, moderate research). Allopurinol in gout is such a generic, but it shares this subject asset's target, so it is Level 1 as target-specific SOC. For a subject asset sharing neither its target nor its mechanism, it would stay at Level 2, like modafinil in narcolepsy.

**Other entries.** An active same-target program is Level 1 at any stage, as is a Phase III program or one under regulatory review in gout. An active Phase II program meeting no Level 1 criterion is Level 2.